A freelance translator tried building a vocabulary drill with Claude in the summer of 2025. Months later she wonders whether such apps have since gained lasting storage for their data, and whether anything else was added that she should read up on.

Anthropic announced two additions in an update dated October 21, 2025: "Artifacts now support MCP and persistent storage." Artifacts are the shareable apps, tools and games that Claude creates when a user describes an idea, and her drill is one of them. The update was attached to Anthropic's June 25, 2025 announcement of AI-powered artifacts, so both kinds of support were announced about four months after it. Persistent storage is the addition that matches her first question, and MCP support is the other change announced the same day.